The error `cannot find symbol` is what the Java compiler reports when code written against the Anthropic Java SDK uses a wrong member name. Because it points at the mistake, a developer can write the Claude API code with the names found so far and let compilation flag any that are off. Compiling and running a separate reflection program to list members is unnecessary and risky: the first build is slow enough to be backgrounded in many environments, which leaves the developer stuck in a polling loop.